**Proofreading exercise: five errors in a team wiki entry about the Claude Platform**

Find the mistake in each draft line, then read the correction.

*Draft 1: "Claude Fable 5 and Claude Mythos 5 were both open to everyone."*
At the June 9, 2026 launch, `claude-fable-5` was the most capable model open to all customers, while `claude-mythos-5` was for Project Glasswing participants. They shared a default 1M token context window, 128k max output tokens, and always-on adaptive thinking. Claude Fable 5 required 30-day data retention and was unavailable under zero data retention.

*Draft 2: "Fable 5 refusals are retried automatically, batches included."*
The `fallbacks` parameter, announced June 9, 2026, was opt-in. It re-ran refused requests on another model, billed at the fallback model's rates. It was a beta on the Claude API and Claude Platform on AWS, without Message Batches API support.

*Draft 3: "The Swift package runs Claude on the device."*
The beta package of June 9, 2026 made Claude a server-side `LanguageModel` in Apple's Foundation Models framework. Apps called it through the same `LanguageModelSession` API as Apple's on-device model, on iOS 27, macOS 27, visionOS 27, and watchOS 27 (beta).

*Draft 4: "Claude Opus 4.1 was retired on June 5, 2026."*
June 5 was the deprecation announcement for `claude-opus-4-1-20250805`. Claude API retirement was scheduled for August 5, 2026, with Claude Opus 4.8 recommended.

*Draft 5: "On AWS, `GetEnvironment` covers the Activity Feed."*
The Compliance API Activity Feed, `GET /v1/compliance/activities`, reached Claude Platform on AWS on June 9, 2026, authorized by the IAM action `ListComplianceActivities`.